A podcast network's show-notes agent takes transcripts, writes draft files, checks references and assembles a weekly digest. Most of the developer's time now goes into plumbing: a hand-written loop, a database for history, a server for running scripts, and glue code for coordinating several agents.

Claude Managed Agents replaces that plumbing. It is a prebuilt agent harness on Claude Platform that runs on managed infrastructure, and it is the choice over the Messages API for complex, long-running agents. Anthropic runs the tool loop, the cycle of calling tools and feeding back results, along with multiagent orchestration. Sessions keep the history and the files, so drafts and context need no separate store. The sandbox, where the agent does its work, is either a Linux container hosted by Anthropic or a self-hosted sandbox. With the Messages API, the loop, history and sandbox would all remain the developer's job.